**Q: I've read plenty about what breaks going from Claude Opus 5 to Claude Fable 5.2. What can I leave alone?**

The basic integration stays. Claude Fable 5.2 follows the same Messages API and tool use patterns as Claude Opus 5. The context window is still 1M tokens, maximum output is still 128k tokens, and mid-conversation system messages (`role: "system"` messages placed partway through a conversation) remain supported on the platforms that offer them.

The limits carry over along with the features. Claude Opus 5's restrictions on prefill and on sampling parameters also apply to Claude Fable 5.2, so the move isn't a chance to bring back anything Claude Opus 5 restricted there. Specific settings do differ, including disabled thinking and forced `tool_choice`, which Claude Fable 5.2 rejects.